After a config cleanup, the fare-rules helper in an airline-miles optimizer stopped returning anything from the web. Nobody removed its tools, and `web_search` and `web_fetch` still appear in its configuration. The only edit was to the lead agent, whose permitted sites were trimmed to a few loyalty-program blogs, while the helper is still limited to airline websites.

This is a domain-list mismatch in Claude Managed Agents (beta). In a multiagent session, a coordinator delegates to agents on its roster, and a roster agent's `allowed_domains` is intersected with the coordinator's current allow-list. Blogs and airline sites have nothing in common, so the intersection is empty. The tool stays present, and each call fails with `url_not_allowed`.

To repair it, add the airline domains to the coordinator's `allowed_domains`, or change the helper's list so that it sits inside the coordinator's.